One plain object is enough to offer Claude a shell tool when calling the Claude API from cURL or from the Ruby, TypeScript or Python SDK. It needs neither a description nor an `input_schema`, because Anthropic defines the tool and its inputs are built into the model. The application still runs each requested command itself. The object names the type `bash_20250124` and the tool name `bash`:

```json
{"type": "bash_20250124", "name": "bash"}
```